**What plugin text can influence in scan-plugins**

The `scan-plugins` action in anthropics/claude-plugins-community sends each plugin's files to a reviewing model, `claude-opus-4-8` by default, with no tools. According to the isolation note in its README, text in a plugin can therefore at most change that plugin's own verdict. The note names three limits on that effect: the policy prompt, a strict check of the answer's shape, and human review.